**Q: Coming from the Messages API, I send model and prompt with each call. With Claude Managed Agents, is the agent config also something I pass per run?**

No. An agent is a persistent resource, and its lifecycle is create once, run many, update in place.

During setup, call `agents.create()` a single time and save the resulting agent ID in config, an environment variable or a database. At runtime, each invocation calls `sessions.create()` with `agent` pointing at that saved ID. In the Python SDK, reading the IDs from environment variables:

```python
import os

session = client.beta.sessions.create(
    agent=os.environ["AGENT_ID"],
    environment_id=os.environ["ENVIRONMENT_ID"],
)
```

When the prompt or tools need to change, update the existing agent instead of making a new one. Agents are versioned objects, and updating in place is how that versioning is meant to be used.